**How does the Chat SDK × Claude Managed Agents demo get what the agent is doing during a turn out to whoever is watching?**

That job belongs to `src/activity.ts`. In this quickstart, found at `managed-agents/chat-sdk` in anthropics/claude-quickstarts, the file does in-process fan-out of turn activity to live subscribers. Fan-out means that the activity of a turn is distributed to every subscriber listening, and in-process means that this happens inside the running server process. The app is a research analyst in a browser chat, built on Vercel's Chat SDK and Claude Managed Agents, and its page shows a live feed of the tool calls that the analyst makes while it works on a reply.